Students flood a homework-help site on weekday evenings, and its agents run code for them all night. The operations lead has penciled in a cluster upgrade for Tuesday evening and assumes that nobody will notice. The site runs self-hosted Claude Managed Agents on Google Kubernetes Engine (GKE), and the upgrade begins the move from the Agent Sandbox `v1alpha1` API to `v1beta1`.

That assumption is unsafe. Each session gets its own sandbox pod, where a worker runs the agent's shell and file tools, and sandboxes can stop working from the cluster upgrade until the move ends. The exposed period covers the whole move and is not limited to the upgrade.

Two precautions follow. The lead first rehearses the move on a staging cluster. Then the lead performs it in production while few sessions are running, which for this site rules out a weekday evening.